**Q: I've heard Anthropic can supply hooks to sessions on my own runners. Will they overwrite my hooks, and could a third party inject code that way?**

A: They don't overwrite anything. When Anthropic's control plane supplies Claude Code hooks to a session in a self-hosted environment (public beta on Team and Enterprise plans), the runner installs them alongside your own configuration. The control plane populates those scripts from fixed constants in its own deployment, never from per-session or third-party input.

Two requirements apply. The runner needs Claude Code v2.1.229 or later, since older runners ignore supplied hooks. The supplied hooks also run `python3`, so install `python3` in your runner image.